**I've got an old spreadsheet with Claude API cache write rates and the batch discount typed in. Those are constants, right? I want to reuse it to estimate savings.**

They aren't constants. Pricing multipliers on the Claude API, including cache write rates and the batch discount, are accurate as of a point in time and can change. Check each against Anthropic's current Pricing page before you calculate a savings ceiling, which is the most a given lever could take off your bill. As of writing, cache writes cost 1.25x by default and 2x for the 1-hour duration, and batch processing saves 50%, but verify those figures as well. Where the live page disagrees with your spreadsheet, use the page. Look up the cache-read rate separately for each model, because it varies between them.